One holding in a client's account won't match anything on the analytics platform. Short on time, Nadia, the advisor, types, "Just pick something similar so the risk numbers run."

The `/pre-meeting` skill in Anthropic's Claude for Financial Advisors plugin doesn't let Claude do that. Its rule is "No stand-in holdings." A proxy is a substitute used for a position that wouldn't resolve, and the skill says it is never Claude's own pick. Being asked to choose one does not count as the advisor naming it, so Nadia's message leaves the choice unmade. If a proxy is to be used, she has to name it herself. The wider rule is that no portfolio is saved to the analytics platform on positions the advisor didn't supply.